**Q: Someone told me the Zoom plugin shows a delete scope just for listing a queue's supervisors in Zoom Contact Center. Sounds odd. True?**

It is true. The granular OAuth scopes reference in the Zoom plugin for Claude (`anthropics/knowledge-work-plugins`) gives one scope for all three supervisor endpoints:

```
contact_center:delete:queue_supervisor:admin
```

That string appears beside "Assign queue supervisors", "List queue supervisors" and "Unassign a queue supervisor". The Queues table shows no `read` or `write` scope for supervisors. Queue agents are treated differently in the same table: they are listed with `contact_center:read:list_queue_agents:admin`, assigned with `contact_center:write:queue_agent:admin` and unassigned with `contact_center:delete:queue_agent:admin`.